The "Cut latency" goal of the `/claude-api hillclimb` subcommand directs it to test alternative prompt wordings against a project's eval, the suite that scores the quality of a Claude API application's outputs. It suits a specific stage: the model and effort level are already decided and wording is the work that remains. A runnable eval is required. Without one, the `latency-optimize` workflow first says that the eval is missing and offers `/claude-api build-eval` once.